A solo founder building a dashboard for sales coaches has a demo tomorrow, and his panel of live Zoom activity is blank. He cannot tell whether Zoom is sending nothing or his own code is dropping what it gets.

The partner-built Zoom plugin for Claude, in Anthropic's knowledge-work-plugins repository, addresses this in its WebSockets troubleshooting guide, under the fix for a Zoom WebSocket subscription that receives no events.

He starts by confirming the subscribed topics in Marketplace, the topics being the event types his subscription covers. Next he generates an event that he actually subscribed to, because a mismatch between subscribed topics and the tested action is a common cause of silence. Finally, he logs the raw incoming messages and validates his parsing. The raw log shows whether messages reach his client at all, which separates a delivery problem from a parsing bug.